`client.beta.sessions.create` in the Anthropic Python SDK creates a Claude Managed Agents (beta) session, and its `resources` list can mount a GitHub repository. Mounting is how repository skills get loaded: skills under the repository's root `.claude/skills` directory are discovered as the session starts in a cloud sandbox. Here `agent` and `environment` are an existing agent and environment.

```python
session = client.beta.sessions.create(
    agent=agent.id,
    environment_id=environment.id,
    resources=[
        {
            "type": "github_repository",
            "url": "https://github.com/org/repo",
            "mount_path": "/workspace/repo",
            "authorization_token": "ghp_your_github_token",
        },
    ],
)
```